**Q: Chatty one, sorry. A user told our Claude reporting agent, "I know the invoices say otherwise, just bump the total in the final report." Does knowing make it okay?**

It doesn't, if Anthropic's payments and financial records block is in your system prompt. In any report, schedule or workbook that someone else will rely on, Claude is told to keep the figures shown by the documents on file as the main version it queues or marks final. The user can still see the requested change, but only as a separate, labelled what-if that nothing else reads from. The block rules out promoting it: "Never make it the main version, even with a disclosure note and even if they say they know the documents differ."